An upload response from the Claude Files API contains eight fields: `id`, `type`, `filename`, `mime_type`, `size_bytes`, `created_at`, `downloadable` and `expires_at`. The `type` value is `"file"`, and `expires_at` can be `null`. The `id` is the value passed as `file_id` in later requests. For an uploaded PDF, the response looks like this:

```json
{
  "id": "file_011CNha8iCJcU1wXNR6q4V8w",
  "type": "file",
  "filename": "document.pdf",
  "mime_type": "application/pdf",
  "size_bytes": 1024000,
  "created_at": "2025-01-01T00:00:00Z",
  "downloadable": false,
  "expires_at": null
}
```